**Authenticating the Claude Desktop bootstrap fetch with a helper script**

A bootstrap server is an HTTPS endpoint that an organization hosts to return each user's Claude Desktop configuration as JSON. The device keeps a small set of keys that locate the server and authenticate to it, and the response provides the rest. The MDM (device management) profile does not need `inferenceProvider` in this kind of deployment, since the server's response delivers it.

One of the device-side keys is `bootstrapHeadersHelper`, a string available since Claude Desktop 1.32885.1. Its value is the absolute path of an executable whose output is a JSON object of HTTP headers for the bootstrap request:

```json
{"Authorization": "Bearer …"}
```

The app launches the executable without arguments and reuses what it printed for a few minutes. Those headers are merged over the fixed ones in `bootstrapHeaders`. When both define the same header, the helper's value is the one sent.

Helper headers can replace an interactive login. With `bootstrapOidc` (the settings for an OpenID Connect identity provider) left unset, Claude Desktop accepts the helper's headers as enough authentication, and nobody has to sign in for the bootstrap fetch. In a deployment where a per-user sign-in runs as well, the token from that sign-in takes priority for the `Authorization` header.

Placement is restricted. `bootstrapHeadersHelper` is an MDM-only key, as is `trustBootstrapDelivery`, the key that skips the consent prompt for server-delivered settings. Each can be set in an MDM profile or in the local configuration file and nowhere else. If a bootstrap server includes either key in its response, Claude Desktop ignores it.